**Once I approve the buy list in restock, the purchase orders go straight out to my vendors, don't they?**

They don't. In Step 2 of the `restock` skill in Anthropic's Small Business plugin, the `inventory-planner` skill drafts one purchase order (PO) per vendor for the approved lines, plus an email written in the owner's voice. Both wait for an explicit yes that is separate from the buy-list approval, and Claude is told to state the vendor, the line items, and the total before asking. The two approvals cover different decisions. Approving the buy list is agreeing on what to order, whereas sending the PO commits the money and spends the vendor relationship.